At a software consultancy, a platform engineer maintains a wrapper script that wipes the environment variables and then starts Claude Code for the firm's third-party (3P) deployment of Claude Desktop. She needed to know whether the November update required a change to it.

It did. Claude Desktop v7.37095.0 (2026-11-24) added `CLAUDE_CODE_DISABLE_SHIP` for third-party deployments. The app sets this variable to keep Claude Code 2.1.331's new `/ship` and `/steward` commands off. A custom launcher that starts Claude Code and clears or filters the environment has to export the variable itself:

```bash
# after the environment has been cleared or filtered
export CLAUDE_CODE_DISABLE_SHIP=1
```

Order matters here. The export must come after the clearing or filtering step, so she placed the line between the wipe and the command that starts Claude Code.